**Honestly not sure whether I need to care about thinking validity after compaction. My app summarizes in the background while users keep chatting with Claude. Am I affected?**

Possibly. Turns that arrive while the Claude API is writing the summary end up after the compaction block, which makes them kept turns. The other kind of kept turn is a recent one that you deliberately left out of the compaction request.

Their thinking matters only when two things are true: you send thinking blocks back to a model with preserved thinking, such as `claude-opus-5-5`, and you keep turns after the block, or after a summary or cut of your own. If you return thinking blocks and users chat during summarization, both apply to you. Otherwise you can ignore the topic. Compaction with preserved thinking is in beta (`compact-2026-09-04`).